Sofia, a recruiter building her first plugin, has three candidate names for a new agent: `Resume_Screener`, `-screener` and `cv`. She would like to know whether any of them will do.

None fits the agent naming rules in the create-cowork-plugin component schemas, found in Anthropic's anthropics/knowledge-work-plugins repository. An agent is a plugin component stored at `agents/agent-name.md`, and its `name` must be 3-50 characters long. It may use only lowercase letters, numbers and hyphens, and it must start and end with an alphanumeric character. Underscores, spaces and special characters are not allowed.

`Resume_Screener` has capital letters and an underscore. `-screener` starts with a hyphen. `cv` has only two characters. A name such as `resume-screener` meets every rule, following the same shape as the sample agent's name, `code-reviewer`.